Running a self-hosted Claude Managed Agents server outside the Compose stack or the server Helm chart leaves one network restriction for you to add if you use the egress gateway, an optional proxy from sandboxes to the internet. The server sends stored credential values over plain HTTP on the listener that serves this gateway. Limit that listener, by default port 8410 on every interface, so that the gateway alone can connect, as those two deployment methods do.